**Two checks when Anthropic C# SDK spans are missing**

If OpenTelemetry output shows no spans for Claude API calls made with the Anthropic C# SDK, two parts of the setup deserve a look. One is order: registration of the tracer provider, the object that collects spans, has to come ahead of the earliest call you want traced. The other is the source name given to `AddSource`, which ends in an asterisk. Written in full, it is `com.anthropic.sdk.csharp*`.

```csharp
.AddSource("com.anthropic.sdk.csharp*")
```